**Q: We're budgeting for Claude for Government and I figured we'd multiply headcount by a per-user license price. What's the seat fee?**

There isn't one. Claude for Government, Anthropic's platform for federal and state agencies, has no seat fees, so multiplying headcount by a license price won't give you a budget. Agencies pay for usage instead, and they pay in fixed increments. That usage comes with a hard not-to-exceed cap, a ceiling that spending cannot pass. Anthropic explains that the cap keeps spend from exceeding what an agency has obligated. The figure to plan around is therefore the amount of usage your agency intends to obligate funds for.